At startup, a crossword-clue generator fetches its identity token once and stores the string in a global variable. The developer knows that the token is short-lived and is sketching a background thread to overwrite the variable.

The Anthropic Python SDK already decides when a token is needed. Under Workload Identity Federation with Idira Secure Workload Access (SWA), `WorkloadIdentityCredentials` accepts a function as `identity_token_provider`, and the SDK calls it each time it needs a new access token. The function should fetch from the SWA Agent when called and return the JWT-SVID as a string:

```python
from spiffe import JwtSource  # pip install spiffe

jwt_source = JwtSource()


def fetch_jwt_svid() -> str:
    svid = jwt_source.fetch_svid(audience={"https://api.anthropic.com"})
    return svid.token
```

Pass the function itself, as `identity_token_provider=fetch_jwt_svid`, along with the rule, organization, service account and workspace IDs. The return value is `svid.token`, not the `svid` object.